An echo finding in a clinical note is not enough to code a heart-failure subtype, nor is a raised A1c enough for "T2DM with hyperglycemia". What makes either one codable is a statement in the clinician's own assessment. When the assessment names only the condition and omits the complication, the unspecified ICD-10-CM code applies, whatever the labs, vitals or imaging show. This is how the icd10-cm-skill, part of Anthropic's Claude for Healthcare plugin, directs Claude to handle complications and subtypes.